**Two endpoints or one for discovering Agent Skills?** *I figured Anthropic's built-in Skills would have their own catalog, separate from whatever my workspace has uploaded.*

One endpoint covers both. On the Claude API, the List Skills endpoint returns Skills from each source: Anthropic Skills, which are pre-built and maintained by Anthropic (`pptx`, `xlsx`, `docx`, `pdf`), and custom Skills, which you upload through the Skills API and which stay private to your workspace.

When you want just one group, use the endpoint's `source` parameter, which filters the results by where the Skills come from. A screen that shows pre-built and custom Skills separately can therefore be fed by the same endpoint, filtered differently.